Two repair shops with similar names are treated as different businesses in the desk_agent eval from anthropics/claude-cookbooks, so a ledger row counts against a shop only when the full name matches the shop on the estimate. The row must also show SIU flag Y (SIU receives the manual's fraud referrals) and a loss date within the 12 months ending on the date of loss, though it may belong to any policyholder. Step 9.9 of the invented Acme Insurance manual uses this count as the repair shop indicator in its fraud score.